**There's an "Allow for this task" button when Claude asks about my deck. Does it cover just that one deck?**

It covers more. In Claude Desktop on third-party (3P) 20.3155.0 or later, you can choose **Allow for this task** when Claude asks, in a task, to create a design or deck, save one, or upload a file to one. Claude then doesn't ask again in that task for the same kind of change to any of your designs and decks.

The choice applies per kind of change, so allowing saves doesn't also allow uploads. It has limits as well: which files from your folders it covers and how long it lasts both depend on your Claude Desktop version.